**Q: Jotform's Survey Builder shows a "Verified" label in the Claude marketplace. I take that to mean Anthropic built the plugin itself. Is that right?**

No, the plugin was made by Jotform Inc. "Verified" is the developer tier under which Survey Builder is listed in the Claude marketplace, and the tier describes the developer. The marketplace defines it this way: "Verified plugins come from developers whose identity Anthropic has verified." For Survey Builder, then, the label says that Anthropic has verified the identity of the developer behind the plugin. Authorship is shown separately on the listing, which reads "Made by Jotform Inc."